An IT administrator hears that the legal team now uses a tool for litigation holds and asks whether it will lock mailboxes by itself, leaving him nothing to do.

It won't. The `legal-hold` skill in the litigation-legal plugin of Anthropic's claude-for-legal repository does not enforce preservation. It issues the notice, and the preserving is done by IT and by custodians, the people told to keep their material. The skill doesn't reach into systems.

What it does offer him is a flag when a custodian leaves, so that IT can preserve at system level. During `--refresh`, a departure since the last refresh is marked as a preservation action item and recorded as a separate entry in the matter's `history.md`. The departing employee's files and email archive need preserving at IT level, not just through a notice to that person.